**Admin CLI of a self-hosted server: `cma-server-admin`**

`cma-server-admin` sits at the top of the release archive for self-hosted Claude Managed Agents, and you run it from there. Its `bootstrap` command creates an environment and an environment key for workers that you run yourself, a job that isn't done in the Claude Console. The command below pipes in the server API key, held in `ANTHROPIC_API_KEY`, names the environment `my-env`, and uses the quickstart stack's local address:

```bash
echo "$ANTHROPIC_API_KEY" | ./cma-server-admin bootstrap \
  -base-url http://127.0.0.1:8400 -name my-env -key-file -
```